**The Removed section of the MCP Deprecated Features registry**

The Removed section is part of the Deprecated Features registry in the Model Context Protocol (MCP) specification, the page that lists features scheduled for removal. When a Deprecated feature is removed, its row moves to the Removed section with a link to the changelog entry recording the removal. As of specification revision 2026-07-28, no features have been removed under the feature lifecycle and deprecation policy.